**Checking a plugin's websites and terms**

Suppose you want to know which websites the Small molecules plugin in Claude Science uses, or what terms apply to its databases and software. That information is shown when you open the plugin itself, and the same holds for any other Claude Science plugin. Look in the Claude sidebar for an entry named **Plugins**, or for **Customize** if that is what your sidebar has, and open the plugin from there.